**Finding a one-time task that has already run**

Say you asked Claude in a local Claude Code Desktop session, "next Monday at 9am, summarize the pull requests merged since Friday." Once that single run is over, the task may be missing from the **Scheduled tasks** page. To bring a finished local one-time task like this into view, click the sort icon that sits above the list and choose **Include completed**.